**About 93 MB per second of raw video at 1080p**

Roughly 93 MB/sec is the data rate of a raw 1080p (1920x1080) Zoom video stream at 30 fps, since each YUV420 frame occupies 3.11 MB. Dropping to 720p (1280x720) shrinks a frame to 1.38 MB and the rate to about 41 MB/sec. Volumes like these are why buffering and dedicated processing threads are advised for high performance. Both the figures and the advice appear in the raw video capture guide for the Zoom Windows Meeting SDK, part of the partner-built Zoom plugin for Claude.